`authentication_error` with status `401` and the message `Authentication failed` is what the Claude API returns when a Workload Identity Federation exchange of a Microsoft Entra token fails. The response is opaque and does not say why. The deny reason is on the authentication history page of the Claude Console, at `platform.claude.com/keys/workload-identity?tab=history`. After reading it, decode the Entra token and check the four most common Azure-side causes: issuer mismatch, token lifetime, audience mismatch and claim name mismatch.